After a week of vacation, a firmware developer finds that the desktop process keeping Claude Code remotely reachable has exited. Scrolling up, he sees an earlier sign-in warning he missed, followed by an error containing `Poll: Authentication failed (401)`.

The process was Claude Code's Remote Control server, started with `claude remote-control`. The warning, `Remote Control could not renew this computer's connection`, meant it couldn't use his claude.ai login to renew its connection's credential. When the server still can't sign in once that credential has expired, it prints the 401 error and stops.

Recovery takes two steps. First he signs in again as the warning's second sentence says, which in his case was to run `claude /login`. Then he starts the server again in the terminal where it stopped:

```text
claude remote-control
```